Three months have passed without a single edit to the incident playbooks, and a director of infrastructure is drafting her quarterly update. She would like to report that as a success, and she needs some numbers to go beside it.

For ongoing evaluation, `eval/replay.md` in Anthropic's On-Call Kit lists three things to track: time-to-first-diagnosis, human-agreement rate and escalation rate.

The same file warns against her reading of the quiet quarter. A quarter with no playbook amendments does not mean the playbooks are perfect. The kit says to check whether entries in lessons.md are being promoted, because the graduation path may have stalled. Before calling the quarter a win, the director should look at whether any recorded lessons have been promoted at all.